While tidying a launch script, an engineer at a ski-resort snow-report service redirects its standard input from `/dev/null`. Afterward the per-session credential reaches the container blank.

Standard input is where that credential arrives. In Claude Managed Agents (beta), `ant beta:worker poll --on-work` calls your spawn script, the launcher for one session's self-hosted sandbox, and sends the claimed work item as JSON on stdin. The poller does not set `ANTHROPIC_WORK_SECRET`. The script extracts it from the item's `secret` field:

```bash
ANTHROPIC_WORK_SECRET="$(jq -r '.secret // empty')"
export ANTHROPIC_WORK_SECRET
```

These lines are the reason the example script needs `jq` on the poller host. Anthropic issues the secret for that one session, and the worker in the sandbox authenticates with it. Pass it only into the sandbox serving that session, and never log it.